**Is there a Claude plugin for looking up nonprofits and the funders that support them?**

Yes, the Candid plugin covers that. It is listed in the Claude marketplace at claude.com/marketplace/plugins/candid, under the name Candid, with the one-line description "Research nonprofits and funders using Candid's data." That line names both subjects of the plugin, the nonprofits and the funders, and it identifies Candid as the supplier of the data that the research draws on. The listing page has an "Add to Claude" link, which opens in a new tab.